To learn which of your Claude Code skills have frontmatter YAML that fails to parse, you can check a whole skills directory with one command, as long as you run Claude Code v2.1.233 or later. Personal skills live in `~/.claude/skills` and project skills in `.claude/skills`, so pass whichever path holds the `SKILL.md` files in question. The command is `claude plugin validate`, followed by that directory:

```bash
claude plugin validate ~/.claude/skills
claude plugin validate .claude/skills
```